**Q: A nightly backfill job floods our trace viewer with Claude spans nobody reads. Must I rip out the OpenTelemetry provider to silence it? Python SDK.**

Leave the provider in place. The Anthropic Python SDK lets you turn spans off per client: construct the client that the backfill uses with `open_telemetry=False`.

```python
from anthropic import Anthropic

backfill_client = Anthropic(open_telemetry=False)

message = backfill_client.messages.create(
    model="claude-opus-5-6",
    max_tokens=1024,
    messages=[{"role": "user", "content": "Hello, Claude"}],
)
```

The setting applies to that one client. `open_telemetry` is the same option that takes a dict of tracing settings elsewhere, and `False` is its form for disabling spans.